Financial analysis, spreadsheets, slide decks, and documents call for a model that does what it was told, keeps to the assigned scope, and delivers professional-grade results. Claude Fable 5 does all three on these tasks. Enterprise workflows of this sort are one of the areas in which Claude Fable 5 has advanced beyond Claude Opus 4.8.